A team behind a Claude travel-itinerary planner wrote a quick loop to score one prompt. It restarts from zero after a crash and can hang on one slow case, and comparing a second prompt would mean restructuring it.

The claude-api skill's `runner-scaffold.mjs`, a template for the program that runs and grades eval cases, covers this ground. It includes:

- rep-aware filenames with resume, where a rep is one repetition of a case
- frozen-pairwise-reference handling
- a read-only `_state.json`
- jittered backoff
- a per-case wall-clock ceiling
- a served-model assertion
- a harness-integrity gate
- a failure sidecar file

These properties are already shaped for hillclimbing, the loop of trying changed variants of the app round after round. Once the planner's baseline runs on the scaffold, adding a `v2` variant later takes one flag and no refactor.